**Q: Where do I enter the client ID and secret for Claude on my authorization server? I'm wiring it to Claude Tag's federated agent access and our token endpoint requires client auth.**

Claude sends no `client_id` and no client secret, so the token endpoint must accept the grant without client authentication. The request is a form-encoded `POST` with `Accept: application/json`, and its fields are:

```
grant_type=urn:ietf:params:oauth:grant-type:jwt-bearer
assertion=<Claude's identity token>
resource=<value, if you set one>
scope=<value, if you set one>
```

The identity token travels in `assertion`, and `resource` and `scope` appear only if you set them. When your server rejects the grant, Claude reports `injection failed` with HTTP 502.